Suppose every department pays for the work done in its own claude.ai projects, and finance wants last month's spend listed per project and per cost code. A Claude Enterprise organization gets both views from one report grouped by project and by project tag, the label that carries the code. Either grouping also works alone. This capability belongs to the Usage and Cost Analytics API, is in beta, and is identified by the header value `analytics-usage-cost-2026-08-24`.